**Q: Embedding Zoom in Electron. The Meeting SDK JWT gets signed on the backend, not in the app, right?**

Right. In the typical flow that the partner-built Zoom plugin for Claude lays out in its Electron Meeting Embed use case, the first step belongs to the backend, which signs a short-lived Meeting SDK JWT (JSON Web Token). The Electron app takes over from there. As the second step, it initializes the SDK and authenticates. As the third step, the app joins or starts the meeting and binds controllers. The opening sequence is therefore token signing on the server side, then SDK initialization and authentication in the desktop app, then entering the meeting.